An accountant supporting a buyout has prepared earnings adjustments and a working capital review, and asks where they will appear in the paper going to the approval committee and how much room they get. In the format used by the ic-memo skill from Anthropic's `anthropics/financial-services` repository, they belong in section IV, Financial Analysis. At 2-3 pages, it is the longest section of the investment committee memo.

The section has four parts. Historical performance covers revenue, EBITDA (earnings before interest, taxes, depreciation and amortization), margins and cash flow. The other three are quality of earnings adjustments, working capital analysis and capex requirements, where capex means capital expenditure. The accountant's two pieces of work map to the second and third parts, and the skill calls for financials to be shown in tables.